So that outbound network traffic is filtered, GitHub Actions jobs that call Claude in the Claude Agent SDK for Python's repository (anthropics/claude-agent-sdk-python) run on a particular GitHub-hosted machine. Its CLAUDE.md warns, "Do not move a job that calls Claude to another runner." This safeguard is called the egress-firewall runner, and a job has it when it sets `runs-on: ubuntu-24.04-firewall`.